**Enterprise Managed Auth and MCP tunnels in Claude Enterprise**

*We were counting on auto-connect with Enterprise Managed Auth so that nobody has to log in to our OAuth-protected MCP server. Does that carry over when the server is behind an MCP tunnel?*

It doesn't. Auto-connect with Enterprise Managed Auth isn't functional through a tunnel. Every member therefore completes the OAuth sign-in to the MCP server individually, so tell your members to expect that step when you roll the server out.

OAuth can also affect your route count. If the tunnel has a route for an OAuth authorization server, that route counts toward the tunnel's maximum of 100 routes.